`feedback.json` is the file that holds a user's review comments in skill-creator, a skill in Anthropic's claude-plugins-official GitHub repository for creating and improving skills. Claude reads it once the user says the review is finished. The file has a `reviews` array, and each entry carries `run_id`, `feedback` and `timestamp`. A top-level `status` field sits beside the array.

```json
{
  "reviews": [
    {"run_id": "eval-0-with_skill", "feedback": "the chart is missing axis labels", "timestamp": "..."},
    {"run_id": "eval-1-with_skill", "feedback": "", "timestamp": "..."},
    {"run_id": "eval-2-with_skill", "feedback": "perfect, love this", "timestamp": "..."}
  ],
  "status": "complete"
}
```